**Worked example: a misleading result in a Claude model and effort comparison**

A team runs a multi-turn assistant on the Claude Messages API with prompt caching enabled. It is comparing combinations of model and effort on its eval to find a cheaper one.

**First trial.** The team lowers the top-level effort for the later turns of each conversation and expects to save money. Cost goes up, and the tempting conclusion is that the model is wasteful at the lower setting. The cache offers another explanation. Top-level effort shapes the rendered prompt on the Messages API, so altering it in the middle of a conversation can invalidate the cached prefix in whole or in part. The trial may have measured a lost cache instead of the model's behavior.

**Correction.** The team checks whether its model and its `thinking` setting accept the per-message form of effort. They do in this case, so the trial is rerun with that form, which keeps the cache. On a model or `thinking` setting that does not accept it, this option would be unavailable.

**Second trial.** The team moves to a stronger model. Because the prompt cache is per-model, the earlier verification does not cover the new one, and the team repeats the cache check before recording any cost.

**What the two trials share.** Caching was never one of the variables under comparison. It is configuration, and every cost number depended on its being healthy. Its typical failure is silent invalidation, which lets a change of model or effort pass for a cost regression caused by the model. The team adds a cache check after each step of the comparison in place of its single check at setup.